**Tool reference: the commerce-agents merchant agent on Managed Agents**

The merchant agent in anthropics/commerce-agents draws on three groups of tools when it is hosted on the Managed Agents API (beta).

The largest group is the 18 merchant tools served by the `merchant` MCP server. This toolset is deny-by-default, so a tool added to the server cannot be used until the manifest, `agent.yaml`, enables it.

| Kind | Tools | Confirmation |
|---|---|---|
| Reads | `get_business_snapshot`, `query_metrics`, `get_campaign_performance`, `search_listings`, `get_listing`, `get_inventory_alerts`, `get_order_issues`, `get_pricing_context`, `get_pending_changes`, `recall_memories` | None |
| Staging | `stage_listing_update`, `stage_price_update`, `stage_inventory_action`, `stage_promotion`, `stage_campaign` | None |
| Discarding | `discard_change` | None |
| Gated | `save_memory`, `apply_change` | `always_ask` |

Staging tools need no confirmation because a staged change is only a recorded proposal and nothing live is altered. The two `always_ask` tools pause the session until they are confirmed.

The second group is the four presentation tools. These are custom tools that run in the business's portal, not on the MCP server: `present_metrics`, `present_digest`, `present_change_preview` and `present_suggestions`. On this path a staged change is previewed with `present_change_preview`.

The third group is the platform's built-in agent tools, of which only `read` is switched on. The platform loads skill bodies through it.

One tool is not available here. `run_analysis` is not part of the Managed Agents path, since the manifest has no entry for it and the system prompt, `system.md`, has no rule about analysis.